**Why does an MCP tunnel have a token, TLS and OAuth? Seems redundant.**

Setting one up for Claude Enterprise, and I'd like to know whether these overlap.

**Answer:** Each one blocks a different attacker. The outbound connection is TLS opened by the tunnel client and authenticated with a connect token; it keeps clients without a valid token from receiving your tunnel's requests. The TLS session encrypts traffic from Anthropic to your proxy through the tunnel, so networks and systems in between can't read or change MCP payloads. OAuth sign-in on each MCP server deals with traffic that has already reached the server, and stops it from using MCP tools without authorization. Even with all three layers, some threats remain, including an attacker impersonating your proxy with stolen credentials.